Users of Claude Desktop on third-party (3P) can't export their data to a zip file or import it on a new device until an administrator allows it, because export and import both start turned off. Reviewing what can leave and enter a device comes before enabling them. In managed configuration, the administrator then supplies two fields, each set to true, and keeps whatever other fields were set before:

```json
{"enabled": true, "exportEnabled": true}
```

The setting that takes this value is `claudeAiImport`.